# How structured output schemas are compiled and cached on Claude 5.5 and earlier

Structured outputs in the Claude API constrain a response to a JSON schema. On Claude Mythos Preview and every model with a version number of 5.5 or lower, such as Claude Haiku 5.5 and Claude Fable 5.2, the API enforces the schema by compiling it into a grammar, which it then caches.

Compilation takes time, and the first request that uses a particular schema pays for it as additional latency. Caching is automatic. A compiled grammar is kept for 24 hours counted from its last use, so later requests with the same schema run much faster. Because the clock runs from the most recent use and not from the moment of compilation, a schema that is used every few hours stays within the window.

Which edits discard the cached grammar depends on what they touch. A change to the structure of the JSON schema invalidates the cache, and the next request waits for compilation again. An edit limited to `description` fields leaves the cached grammar valid. A second trigger exists for requests that combine structured outputs with tool use: altering the set of tools in such a request also invalidates the grammar cache, even if the output schema is the same as before.

The grammar does not govern every part of a response on these models. Its state resets between sections, which means that thinking on Claude 5.5 and earlier models stays free of the schema.